**`custom_id` as the matching key**

The `custom_id` field links each Message Batch result in the Claude API back to the request that produced it. It is needed because the results streamed by `GET /v1/messages/batches/{message_batch_id}/results` carry no ordering guarantee: the first line of the `.jsonl` file may belong to any request in the batch. Read `custom_id` on each line and look up the request by that value instead of by line number.